For a year, a laundry-pickup assistant on Claude Haiku 4.5 has blanked out stale route lookups in past turns to keep requests small. The developer plans a one-line change to Claude Haiku 5.5 and wonders what could break.

Changing the model is safe: Claude Haiku 5.5 reads Claude Haiku 4.5's thinking blocks, so the earlier reasoning is kept. The blanking habit is the risk. Claude Haiku 5.5 runs the preserved-thinking prefix check, which asks whether the conversation before a thinking block is unchanged. Claude Haiku 4.5 does not run it, so a harness that was fine there can fail after the upgrade.

On 2026-10-14, an edited history on Claude Haiku 5.5 returned a 400 with `prefix_mismatch_behavior` set to `"error"`, produced `prefix_binding_mismatch` drops with `"drop_block"`, and recorded `thinking_mismatch_allowed` with the field unset. An append-only history avoids all three outcomes.